A new contributor to Henrik's open-source MCP (Model Context Protocol) server opens a pull request. It changes the release pipeline so that the publishing tool is always fetched from its newest release, to save manual version bumps.

Henrik declines the change. The example GitHub Actions workflows for the MCP Registry (currently in preview) pin the `mcp-publisher` tool to a specific release through a job-level environment variable, `MCP_PUBLISHER_VERSION`:

```yaml
jobs:
  publish:
    env:
      MCP_PUBLISHER_VERSION: v1.8.1
```

The examples use `v1.8.1`. The `releases/latest` URL is mutable, meaning that what it points to can change, and workflows should not switch back to it. When Henrik wants a newer `mcp-publisher`, he upgrades deliberately by editing `MCP_PUBLISHER_VERSION` to the release tag he intends to use.